Deadlines sometimes have to be computed, or rules cited, in a session where no research connector can be reached. The place to disclose this is the reviewer note's **Sources:** line, and a separate standalone banner is not to be used. The reviewer note itself is described in the `## Outputs` part of the plugin's CLAUDE.md file. Claude receives this instruction from the timeline-building `/chronology` skill in Anthropic's litigation-legal plugin, found in the GitHub repository anthropics/claude-for-legal.